A chip-design tooling vendor runs its layout-debugging agent on Claude Mythos 5.2 and wants it to get a second opinion midway through long sessions. The developer tries Claude Opus 5.6, then Claude Fable 5.1, and both attempts fail.

Second opinions come from the advisor tool (beta, type `advisor_20260301`), where the executor model consults an advisor model. Claude Fable 5.2 and Claude Mythos 5.2 executors have the shortest list of any: just `claude-mythos-5-2` and `claude-fable-5-2`. Any other advisor yields a `400 invalid_request_error` that names the pair.

In the advisor role the picture reverses. All executors in the compatibility lists, from Claude Haiku 4.5 to Claude Fable 5.2, accept both models. Setting the tool's `model` to `claude-mythos-5-2` fixes the debugging agent, and the vendor can reuse that definition for its other agents on any listed executor.